A finance team may need CSV reports and workspace-level chargebacks for Claude API spending, along with an alert when spending crosses a threshold. Engineers may want a daily view of token consumption trends and a measure of how efficiently prompt caching works so that they can improve it. A Claude Console organization can build all of these on the legacy Usage and Cost API, where they are the common use cases.